**`has_more` in List Models**

`has_more` is a boolean at the top level of the List Models response (`GET /v1/models`) in the beta Claude API. It indicates whether there are more results in the requested page direction. The direction matters. On a request that pages forward with the `after_id` cursor, the flag refers to results further forward, and on a request that pages backward with `before_id`, it refers to results further back.